Ahead of its spring sale, an estate auction house has to draft catalog entries for thousands of lots. The developer's script loops over them with ordinary Claude Sonnet 5.5 calls, and she estimates 40 million input tokens and 8 million output tokens.

At base prices of $2 per million input tokens and $10 per million output tokens, that comes to $80 plus $80, or $160. Submitting the same requests through the Batch API takes 50% off, and the discount applies to input and output alike. Input works out to $1 per million tokens and output to $5, so the catalog costs $40 plus $40, or $80. Her workload splits its spending evenly, but a job heavy on either side would be halved as well.